Each trivia question that a pub-quiz app gets from Claude is saved along with one response header. The first version sent the same prompt twice, once to read the text and once to read the header.

One call is enough with `.withResponse()` in the Anthropic TypeScript SDK. It returns the raw `Response` from `fetch()` as `response` and the parsed result as `data`:

```typescript
const { data: message, response: raw } = await client.messages
  .create({
    max_tokens: 1024,
    messages: [{ role: "user", content: "Write a geography question." }],
    model: "claude-opus-5-6"
  })
  .withResponse();
console.log(raw.headers.get("X-My-Header"));
console.log(message.content);
```

Before returning, `.withResponse()` reads and parses the body, so `message.content` is ready to use. There are two exceptions. With `stream: true` or a file download, `data` is the unread stream or `Response`. For an error status, the method throws an `APIError`.